**I've handled base64 images plenty of times. Surely Claude can copy the `image_base64` string from a CAIS cited page into a file-writing call and save it that way?**

The CAIS rules in Anthropic's Claude for Financial Advisors plugin forbid this. `render_citation_page`, the CAIS tool that returns cited pages, delivers each page as a JPEG in an `image_base64` field, and Claude is told never to save a page by retyping that field. Two reasons are given: a retyped copy comes out corrupt, and a page can run to two million characters. Claude may save a cited page only with a tool that writes the file from the result itself. If it has no such tool and cannot show the page, it says so and gives the citation and session link.